**Partial and total loss of billing**

With customers already linked through Linked billing (Claude Platform, beta), billing can be lost in part or in full by an action on one account. The partial case: customers' own OAuth tokens no longer bill, which follows from switching the app to a different operator. The total case: nothing bills as your app at all, which follows from archiving the current operator. The account involved in both is the operator service account, the non-human account selected on your OAuth app.